**We run Claude Managed Agents through Claude Models on Google Cloud. As far as I know, any recent Opus takes `speed: "fast"`. Can I set it on Claude Opus 5?**

Not on that platform. In Claude Managed Agents (beta), fast mode on Claude Opus 5 is available on the Claude API only. Claude Opus 5.5 supports it on both the Claude API and Claude Models on Google Cloud (Anthropic managed), so that model fits your setup. Set it in the agent's `model` config object:

```python
model={"id": "claude-opus-5-5", "speed": "fast"}
```

Falling back to an older Opus will not help: fast mode for Opus 4.7 and Opus 4.8 has been removed, and `speed: "fast"` on either returns an error. The availability listed here for Claude Opus 5.5 and Claude Opus 5 describes Managed Agents, not Messages API requests.